A tool's run function is the one place where an approval gate works in every SDK that offers the Claude tool runner (beta), the helper that loops between the Claude API and your tool code. The function first checks whether the person approved the action. If they refused, it skips the work and returns a "user declined" result, which the runner passes to Claude as it would any tool output. This is the option for agents that stay on the runner. For human-in-the-loop approval in general, the manual agentic loop, where your own code drives each request, remains the recommended design.